**`/plugin` and removing a marketplace**

The `/plugin` command in Claude Code asks a question before it removes a marketplace. Version 2.1.327 improved that question so that it now says the settings and saved data of the marketplace's plugins are deleted. The user sees that consequence before answering.

```
/plugin
```